**Ten cents, forty cents, eighty cents, two dollars**

One request cost $0.10 USD on Claude Haiku 5.5 (at its long context prices), $0.40 on Claude Sonnet 5.5, $0.80 on Claude Opus 5.5 and $2.01 on Claude Fable 5.1. An ordinary turn served from the prompt cache ran to $0.005, $0.010, $0.020 and $0.026 on those models in the same order. Anthropic's figures use list prices, a prompt slightly above 100,000 tokens and `max_tokens` set to 16. The expensive request was the first one at the 1-hour cache duration to add a turn to a conversation previously cached for 5 minutes, which rewrote the full prompt.